**Q: The algorithmic-art skill mentions a flow field example. What stops Claude from handing everyone that same flow field with small tweaks?**

The skill addresses this in a "Critical reminder". Anthropic's algorithmic-art skill, in the anthropics/skills repository, tells Claude that the template, `templates/viewer.html`, is the starting point, not inspiration, and that the algorithm is where to create something unique. Its wording is "Don't copy the flow field example - build what the philosophy demands". The philosophy is the algorithmic philosophy, the written description of the computational approach that Claude creates first from the user's request. The reminder also names what Claude should carry over: the exact UI structure and the Anthropic branding from the template.